Inside an approval function for Claude's browser toolset (beta, TypeScript and Python SDKs), the action name, its input and the tab's address all arrive on one object. TypeScript reads them as `ctx.member`, `ctx.input` and `ctx.tabURL`. Python uses `context.member`, `context.input.to_dict()` and `context.tab_url`, importing the class from `anthropic.tools.browser`. Handle an absent address, since it may be `undefined` in TypeScript or `None` in Python. The object passed to `confirm` is a `BetaConfirmContext`.

```typescript
import type { BetaConfirmContext } from "@anthropic-ai/sdk/helpers/beta/toolsets";

const confirm = async (ctx: BetaConfirmContext): Promise<boolean> => {
  if (ctx.member !== "javascript_exec") {
    return true;
  }
  return ctx.tabURL !== undefined;
};
```